**Coding agent that clones a repo and needs a secret in an env var: any server prep?**
*Just installed self-hosted Claude Managed Agents, and I'd like to know what to turn on before I write the setup script.*

Turn on two features, both off after installation. Until Git repositories are set up on a self-hosted Claude Managed Agents server, you can't create a session with a `github_repository` resource. Until environment variable credentials are set up, you can't create an `environment_variable` credential. Each one has its own server setting, so enabling one doesn't cover the other. Configure both before you create the application's agents, and then run the script that creates the credential and the repository sessions.